Sending requests to Claude through Microsoft Azure AI Foundry from TypeScript starts with a client object that is given credentials and a Foundry resource name. In the Anthropic SDK for Microsoft Foundry, that object is built from the class `AnthropicFoundry`, brought in by name from the `@anthropic-ai/foundry-sdk` package.

```ts
import { AnthropicFoundry } from '@anthropic-ai/foundry-sdk';

const client = new AnthropicFoundry({
  apiKey: process.env.ANTHROPIC_FOUNDRY_API_KEY,
  resource: 'example-resource',
});
```